A medical billing company runs its invoice-coding service on Claude through Amazon Bedrock and holds a Business Associate Agreement (BAA) with Anthropic. Its lead developer is drawing up a plan to add Enterprise Frontier Safeguards (EFS), an Anthropic program in beta, and figures that if Bedrock is a problem, the service can move to Google's managed offering. Neither route works for now. For a company with a BAA, EFS is not currently available on Amazon Bedrock or on Claude Models on Google Cloud (Google managed). Moving between those two leaves the restriction in place. Claude Platform has its own condition: accepting the terms there gives EFS access only to organizations that don't process protected health information (PHI), and a BAA doesn't change that.